A no-code automation at a farm-equipment rental company calls Anthropic over plain HTTP to check where alerts are being sent. The path is spelled correctly, yet the answer is `404`.

With organization webhooks, a beta on the Claude API, `404` can point at the request itself rather than a missing resource. Two things to check are the header and the credential. Every request must carry this header, which the SDK and the CLI send automatically but a raw HTTP step doesn't:

```
anthropic-beta: webhooks-2026-10-07
```

A kind of credential that these requests don't accept also produces `404`. The accepted kinds are an Admin API key, an access token with the `org:admin` scope, and a personal or service account key scoped to the organization. If both are right, the feature may not be available to the organization.